**What's `schemars` doing in the feature list of the Anthropic Rust SDK? Do I need it?**

Turn it on if you use the Claude API's structured outputs and want the JSON schemas to come from your own Rust types. That is what the `schemars` Cargo feature adds to the `anthropic` crate: JSON schemas derived from your types, for use with structured outputs. It's optional, so you enable it explicitly:

```bash
cargo add anthropic --features schemars
```

Suppose you have a Rust struct that describes a recipe. With this feature the schema is derived from that struct, and you don't write it out by hand. The SDK is in beta, and minor releases before version 1.0 can include breaking changes.